"Check for workarounds" directs the builder of a non-promptable Claude Platform offering to search for other ways of reaching Claude that skip the limit. The classification depends on limits that the product enforces, so a route around them matters. Anthropic's example is a web app that has a limit paired with an API that doesn't, in which case the offering might still be promptable.